A property management firm's developer hard-coded a short list of security control names and drops any event from Claude Platform that mentions another one. The same script guesses from each name whether the control is checked automatically or by hand.

Both habits need to go. In the Compliance API's Activity Feed, an `org_security_control_attestation_updated` activity reports a change to an attestation on the Security posture page, and its `control` field is a string that identifies the security control, for example `oauth_conditional_access` or `directory_sync_enabled`. The string is opaque: store it, match on it, and display it, but do not parse meaning out of it. An unfamiliar value should be passed through rather than rejected. The activity also does not say whether the control is automatic, manual, or information-only, so the script should remove its guessed column instead of presenting it as feed data.